**Group the summaries at the top, or leave them where they arrive?**

*Designing a timeline view for a Claude Opus 5.6 agent with `display` set in `thinking`. I also wanted to save the summaries as a verbatim record.*

Leave them where they arrive. Once `display` is `"summarized"` or `"updates"` (beta, needing the `thinking-display-updates-2026-08-18` header), walk through the content blocks in order. Render every `text` block and every `thinking` block that isn't empty.

Drop the verbatim-record idea, though. The summaries aren't the model's original wording, so use them for display and nothing else.

There is one more route to consider for your timeline: you can prompt Claude Opus 5.6 for progress updates, the term for text between tool calls that runs longer than a sentence or two.